`disable_parallel_tool_use: true` combined with the `tool_choice` type `auto` limits Claude to at most one tool call in each Claude API response. `auto` is the default type. The limit is a ceiling and does not oblige Claude to use a tool, so a plain text answer with no tool call remains possible.

```json
{"type": "auto", "disable_parallel_tool_use": true}
```